A recipe site's developer sends Claude Opus 4.8 a recipe at `low` effort with the request "Convert the flour quantity to grams." The flour comes back in grams, while the sugar and butter stay in cups. She had assumed the rest would follow, and she had also hoped for a tidied ingredient list without asking for one.

This matches how Claude Opus 4.8 reads prompts. It interprets them literally and explicitly, and the trait is strongest at the lower levels of the effort parameter, the Claude API setting that trades capability for speed and lower cost. An instruction about one item is not silently extended to another item, and the model does not infer requests that nobody made. Her prompt should list everything she wants: "Convert every ingredient quantity to grams, then sort the ingredients in order of use."